Docker Compose prefers a Claude API key exported in your shell over the one written in `.env`, which matters when you are fixing a rejected key on the development stack of self-hosted Claude Managed Agents. A corrected file has no effect while the shell still supplies its own value. The full repair is to edit the key in `.env`, remove any shell copy, and run `docker compose up -d` again in the terminal you use for Compose commands. The variable in both places is `ANTHROPIC_API_KEY`, and `unset ANTHROPIC_API_KEY` removes the shell's copy.